Which role should carry the partial text when a broken Messages API stream is resumed? With Claude 4.5 and earlier models, the saved output starts a new assistant message. Starting with Claude 4.6, that placement changes: the developer adds a user message that holds the saved output and instructs the model to keep going. Recovery code written for Claude 4.5 therefore needs this step changed before it serves Claude 4.6 or later. The step in question is the construction of the continuation request in the capture-and-resume strategy.